**Why won't `/restart` run in Claude Code?**

*I thought `/restart` worked everywhere. It just refused. What is the alternative?*

There are places where `/restart` can't be used. In that case Claude Code shows this message:

```
Can't /restart here. Exit and run claude respawn --all
```

The message names the replacement, which has two steps. Exit Claude Code first, so that you are back at your shell prompt. Then run this command from the shell:

```bash
claude respawn --all
```

Note that `claude respawn --all` is a shell command, unlike `/restart`, which is a slash command that you type inside a session. This is why the message tells you to exit before you run it.